**`tasks/get` in Claude Code**

`tasks/get` is the status request that Claude Code sends to a Model Context Protocol (MCP) server right after the server answers a tool call with a task. It carries `{ "taskId": ... }` and repeats once per poll interval. The MCP tasks extension requires the response to include `"resultType": "complete"`, `taskId`, `status`, `createdAt`, `lastUpdatedAt`, and `ttlMs`, which may be `null`. `statusMessage` and `pollIntervalMs` are optional.

```json
{
  "resultType": "complete",
  "taskId": "build-7f3a9c2e",
  "status": "working",
  "createdAt": "2026-10-22T14:03:07Z",
  "lastUpdatedAt": "2026-10-22T14:05:07Z",
  "ttlMs": null
}
```